# Worked Example: One Agent Delegates to Two Others

Suppose a coordinating agent hands work to an email agent and a database agent. This example applies four recommendations from Anthropic's guide "Zero Trust for AI Agents" to that arrangement.

**Setup.** Each of the three agent instances receives its own credentials, a practice the guide calls credential isolation. Had they shared one secret, a single theft would give an attacker their combined access, and revoking it would disrupt all three. No credential is written into code or configuration files. A secrets management system that logs access and supports emergency revocation injects them at runtime.

**Delegation.** The coordinator asks the database agent to run a query. Because multi-agent systems require explicit trust boundaries, the database agent verifies the coordinator's identity and authorization before accepting. Authorization is checked at each step of the workflow, and no step assumes that the initiating agent held appropriate permissions. Where possible, the messages between agents are logged and unusual delegation patterns are flagged for review.

**Access.** The database agent holds no standing access. Under just-in-time (JIT) access, it requests credentials for this operation, scoped to specific resources for a defined duration, and the permission is revoked immediately after use. Token lifetimes are measured in minutes rather than hours or days. An attacker who compromises the agent infrastructure finds no cached credentials to steal.

**Execution.** Capability restrictions limit what each permitted tool can do. The database tool runs the query but would refuse a schema change. The email agent's tool can read messages, while sending requires separate authorization. In a larger enterprise service such as Active Directory, the guide notes, such limits typically appear as role-based access controls (RBAC) on the provisioned account.